**Q: We already run an internal CA that signs certificates for lots of services. Could I reuse it for a Claude Enterprise MCP tunnel, and what do I hand over to get it added?**

A shared one won't do. The certificate authority (CA) for your own tunnel certificates must be dedicated to the tunnel and meet the CA certificate requirements.

Adding it takes OpenSSL 3 and an Owner. Send only `ca.crt` to an Owner or Primary Owner, and keep the CA key secret. In claude.ai, that person goes to **Organization settings > Tunnels**, opens the tunnel's page, and adds the file with **Add certificate**.